**I'm brand new to writing prompts for Claude. Were there any tutorials recommended for learning it hands-on?**

Two were named in a reference answer from the evaluation in the Claude Cookbook's Retrieval Augmented Generation guide, published July 2, 2024. A reference answer is the expected response that a pipeline's output is graded against. The recommended ways to learn prompt engineering with Claude were the GitHub prompting tutorial and the Google Sheets prompting tutorial.

The answer that Claude 3 Haiku generated in the recorded run named the same pair. It described the GitHub tutorial as "example-filled" and the Google Sheets one as a "lighter weight version", and the Claude 3.5 Sonnet judge accepted it as correct. The recommendation dates from that 2024 evaluation set.